**`list_cost` in `BetaManagedAgentsSessionUsage`**

`list_cost` is an optional field on `BetaManagedAgentsSessionUsage`, the usage object for a session in the Claude Managed Agents beta Sessions API. It reports the cumulative list cost of the session across all turns, priced at public list rates. The value is a `BetaMonetaryAmount` or null, and the field is absent until cost tracking is available for the session.

```
list_cost: optional BetaMonetaryAmount or null
```